**Lab: exploring a saved Claude Code Analytics API response with jq**

Save one response from the Admin API endpoint `/v1/organizations/usage_report/claude_code` as `day.json`, then work through these exercises.

**1. List a record's top-level fields.**

```bash
jq '.data[0] | keys' day.json
```

Expect ten names. Seven are dimensions, which describe the usage: `date`, `actor`, `organization_id`, `customer_type`, `terminal_type`, `subscription_type` and `is_remote`. Three hold metrics: the objects `core_metrics` and `tool_actions`, and the array `model_breakdown`.

**2. Print who acted, and where.**

```bash
jq -r '.data[] | [(.actor.email_address // .actor.api_key_name),
  .terminal_type, .is_remote] | @tsv' day.json
```

The fallback is needed because actors have two shapes. A `user_actor` has an `email_address`, for example `developer@example.com`, while an `api_actor` has an `api_key_name`. The second column names the terminal or environment (`vscode`, `iTerm.app` and `tmux` are sample values). The third is `true` for remote Claude Code sessions and `false` for local ones.

**3. Show sessions and line changes.**

```bash
jq '.data[].core_metrics | {num_sessions, lines_of_code}' day.json
```

`num_sessions` counts the distinct sessions that the actor started. `lines_of_code.added` and `lines_of_code.removed` total what Claude Code changed over all files. A record with 1543 added and 892 removed has a net change of 651, which you compute yourself.

**4. Count rejected proposals in each record.**

```bash
jq '.data[] | [.tool_actions[].rejected] | add' day.json
```

`tool_actions` covers `edit_tool`, `multi_edit_tool`, `write_tool` and `notebook_edit_tool`, and gives each an `accepted` and a `rejected` count of proposals. With rejections of 5, 2, 1 and 0, the command prints 8.